An insurance quoting tool has called `global.anthropic.claude-opus-4-6-v1` on Amazon Bedrock for months. After a routine dependency update, requests begin failing with a 400 error, although nobody touched the prompt or the credentials.

A likely cause is the API version. The latest version of the Anthropic SDK sends API version `2026-10-21` by default, and it does so through Amazon Bedrock too. Claude models numbered 4.6 or lower on the `bedrock-runtime` endpoint don't support `2026-10-21` on Bedrock, so a request to one of them carrying that version can return a 400 error. Claude Opus 4.6 falls in that group.

The remedy is an SDK release from the last major version before `2026-10-21`, pinned at the point of installation. For the Python SDK:

```bash
pip install -U "anthropic[bedrock]<2"
```